**Two records behind a Claude model: its evaluation and its retirement**

A specification table tells a developer what a model accepts and costs. It leaves two other matters open: how the model was assessed and deployed, and how long it will stay available. Anthropic documents these in separate places, and Claude Mythos 5.1 shows how the two records differ.

The first record is the system card, the document that reports safety evaluations. For Claude Mythos 5.1 (`claude-mythos-5-1` on the Claude API) it is a combined document that also covers Claude Fable 5.1, published at https://www.anthropic.com/claude-fable-5-1-mythos-5-1-system-card. The two names refer to the same model with the same specifications and pricing. They differ in access, since Mythos 5.1 is open only to organizations verified through Anthropic's verification programs, such as the Cyber Verification Program. Evaluations are only part of the card's content. It also sets out the deployment decisions taken for both Fable 5.1 and Mythos 5.1.

The second record looks forward. Anthropic gives retirement commitments for Claude models and keeps them on the "Model deprecations" page of the Claude Platform documentation, at https://platform.claude.com/docs/en/about-claude/model-deprecations. Claude Mythos 5.1 was released on September 1, 2026, and its retirement is stated as not sooner than September 1, 2027. The wording sets a lower bound and does not announce a shutdown on that day.

An architect writing an adoption proposal for Claude Mythos 5.1 would therefore cite the joint system card in the paragraph on safety and deployment, and the deprecations page in the paragraph on how long the integration can rely on this version.